# Welcome note for a new Slack administrator: the Claude Tag API

You're taking over Claude's setup in our Slack, so this note covers what you will be working with.

**What the settings do.** Claude Tag settings determine whether Claude is on in Slack, and they shape its behavior, including its instructions and model. The Claude Tag API changes these settings on channels and on workspaces. With it, you can fit Claude to the support team, the design team and the engineering team without opening each channel in claude.ai.

**What you need.** The API is in beta and is offered to Claude Enterprise organizations only. Its beta header is `experimental-claude-tag-2026-10-21`. Requests authenticate with an Enterprise Admin API key, and the SDK samples expect that key in the `ANTHROPIC_API_KEY` environment variable.

**Where values come from.** A channel starts out inheriting its settings from two places: its workspace, and the organization's Slack defaults. An organization owner sets those defaults in claude.ai. When a team is happy with the inherited value, don't touch that setting on its channel.

**Requests that justify a change.** Adjust settings in these four situations:

- One channel needs Claude switched on or off.
- All of a workspace's channels should behave the same way.
- Each channel must be approved before Claude answers there.
- The Slack configuration is kept in a repository.

**An alternative to direct calls.** A team that already uses Terraform should manage Claude Tag with Terraform instead of calling the API.